**We unlinked a customer, and they've already clicked through the approval page again. Billing resumes from that click, doesn't it?**

The click alone isn't enough. In Linked billing, part of Claude Platform OAuth (a beta service whose behavior can change), unlinking ends the connection, the record that ties the customer's Claude organization to their user profile in your organization. New requests that bill the customer stay stopped until you exchange the code that comes from a new approval. If your back end hasn't completed that code exchange, the customer's approval hasn't restored billing yet. Treat the whole stretch from the unlink to a successful exchange as time when you can't bill this customer.